The first session for a tour operator's itinerary agent has been created, and the developer now has two questions: how to tell the agent what to do, and how to watch it work without waiting for the end.

In Claude Managed Agents (beta), a task reaches a session as a `user.message` event whose content holds a text block. With the Python SDK, pass the session's ID to `client.beta.sessions.events.send`:

```python
client = anthropic.Anthropic()

session = client.beta.sessions.create(
    agent=agent_id,
    environment_id=environment_id,
)

client.beta.sessions.events.send(
    session.id,
    events=[
        {
            "type": "user.message",
            "content": [
                {
                    "type": "text",
                    "text": "Draft a three-day walking itinerary and save it to plan.txt.",
                },
            ],
        },
    ],
)
```

For the second question, the session event stream lets you follow the agent's work in real time. If the session targets a self-hosted environment, it stays queued until a worker on your infrastructure claims it.